Reading a refusal's fields without first checking which kind of value is present stopped being safe for beta callers with the 2026-12-22 release of Anthropic's `ant` command-line tool, version 2.24.0. In that release the beta types changed one field from a single shape into a union of possible shapes. The field is `stop_details`, and any code that handles refusals through the beta types needs a type check on it before touching refusal-specific data.